Seating two hundred wedding guests means juggling feuds, families and table sizes, so an event planning tool written in Go makes two Claude Opus 4.8 calls: one for scratch notes and one for the final chart. A single request can do both jobs. In the Anthropic Go SDK, setting the `Thinking` field in `anthropic.MessageNewParams` enables Claude's internal reasoning. The response then contains `ThinkingBlock` content ahead of the final `TextBlock`.

```go
adaptive := anthropic.ThinkingConfigAdaptiveParam{Display: anthropic.ThinkingConfigAdaptiveDisplaySummarized}
resp, err := client.Messages.New(context.Background(), anthropic.MessageNewParams{
    Model:     anthropic.ModelClaudeOpus4_8,
    MaxTokens: 16000,
    Thinking:  anthropic.ThinkingConfigParamUnion{OfAdaptive: &adaptive},
    Messages: []anthropic.MessageParam{
        anthropic.NewUserMessage(anthropic.NewTextBlock(guestConstraints)),
    },
})
```

The code uses adaptive thinking, where Claude decides when and how much to reason. Opus 4.8 needs the field, because leaving it unset means no thinking on that model. `Display` opts in to summarized thinking text, which Opus 4.7 and later omit by default.